**Check who wrote a request body before feeding it to `ant`**

A YAML body copied from someone else deserves the same level of trust as a command typed by hand, or it should not be used. The reason is that it can cause any file readable by you to be read and sent in a Claude API request. The `ant` CLI does this through file reference expansion, which replaces entries like `@./notes.txt` in a stdin document with the contents of the files named.